"What exactly should we be recording?" A data analyst at a publishing house has been asked to set up tracking for the editorial team's trial of an AI tool, and a simple count of logins seems too thin.

Anthropic's Enterprise AI Transformation Guide recommends deploying usage analytics during an AI pilot that track every AI interaction. It lists four things to capture: time spent, features accessed, tasks completed, and error rates encountered. The recommendation belongs to what the guide calls measurement discipline, whose aim is to make the pilot's impact and adoption easier to measure. The guide advises collecting such data automatically wherever possible, for accuracy and to lighten manual reporting. The analyst's tracking plan would cover all four items for each interaction.